**Q: I'd like to make my own skill for Claude, but I've never written a config file and I'm nervous about getting the folders wrong. Is there any help?**

There is a skill for exactly this, called "skill-creator". Agent Skills are folders of instructions, scripts, and resources that Claude loads when needed, and "skill-creator" gives you interactive guidance for building one.

With it, Claude asks you about your workflow, then does the setup itself: it generates the folder structure, formats the SKILL.md file, and bundles the resources the skill needs. Anthropic states that no manual file editing is required, so you describe your process and Claude handles the files.